Counting characters and dividing by a guessed factor is how one developer at a stroller brand estimates what each sorted ticket costs. The Claude API already reports real figures with the response, which makes the guess unnecessary.

In Anthropic's Python evaluation function for ticket routing, one line after the Messages API call captures the usage statistics, meaning how many input and output tokens the call consumed:

```python
message = client.messages.create(
    model="claude-haiku-5-5",
    max_tokens=2048,
    output_config={"effort": "low"},
    messages=[{"role": "user", "content": classification_prompt}],
)
usage = message.usage
```

The function hands `usage` back to its caller with the other results, and cost per classification for Claude Haiku 5.5 is calculated from those token counts. The line comes before the check for a declined request, and usage is returned for declined tickets too, because some refusals are billed.